**Claude Code Base Action: license**

The Claude Code Base Action, published as `anthropics/claude-code-base-action`, is a GitHub Action that runs Claude Code within GitHub Actions workflows and can be used to build custom workflows on top of Claude Code. The project is licensed under the MIT License. Its README points to the LICENSE file for the details of those terms.